Junior engineers at a payroll company learn by watching a code-editing agent built on Claude Sonnet 4.6. To save money, its owner had chosen the cheapest setting. Now the agent edits files without saying why and finishes with little more than "Done."

That behavior follows from effort, the Claude Messages API setting (`output_config.effort`) that controls how many tokens a response uses. During tool use on effort-supporting models such as Claude Sonnet 4.6, lower levels tend to skip the preamble, go straight to action and confirm completion in a few words. Higher levels might explain the plan before acting, give a detailed summary of what changed and write more comprehensive code comments.

Because these learners need the narration, the owner changes the request from `"effort": "low"` to `"effort": "high"` and accepts more tokens per response. A background job that nobody reads could keep the lower level.